The owner of a climbing gym wants the previous version of the route-setting agent back. An encryption key was added during the upgrade, and the old Docker Compose stack now logs `no encryption key is configured`.

In self-hosted Claude Managed Agents, the old release needs that key. A server with a key can't use unencrypted secrets, so any that remain must also be encrypted with `reseal` before the redeploy:

1. Copy the `CMA_STORE__CREDENTIALS_ENCRYPTION_KEY` line from the new `.env` into the old one.
2. Run `docker compose down` in the old Compose directory.
3. In the new Compose directory, start the server and run `reseal`:

```bash
docker compose up --build -d cma-server
docker compose exec cma-server sh -ec '
  case "$(uname -m)" in x86_64) plat=linux_amd64 ;; aarch64) plat=linux_arm64 ;; esac
  exec "/opt/cma-server/bin/$plat/cma-server" reseal -config /etc/cma-server/config.yaml'
```

4. Redeploy the old release.